Picking the right person to submit on Claude Platform comes down to three checks. Does the person sign in with a work email address on the company's domain? Is the person an Organization Admin of the applying organization, rather than the holder of an individual account, which can't apply? Does the same role extend to each organization already linked to it in the Verification Portal? Three yes answers meet the prerequisites for applying to Enterprise Frontier Safeguards (EFS), in beta.